**Q: I'd like to test my STDIO weather server from plain Java code, without opening Claude for Desktop. How do I set up the connection by hand?**

Use the Java `McpClient`, which connects to a Model Context Protocol (MCP) server. For the Spring AI weather server, the setup takes four steps:

```java
var stdioParams = ServerParameters.builder("java")
  .args("-Dspring.ai.mcp.server.stdio=true", "-jar", "/ABSOLUTE/PATH/TO/PARENT/FOLDER/mcp-weather-stdio-server-0.0.1-SNAPSHOT.jar")
  .build();

var stdioTransport = new StdioClientTransport(stdioParams, McpJsonDefaults.getMapper());

var mcpClient = McpClient.sync(stdioTransport).build();

mcpClient.initialize();
```

`ServerParameters` holds the launch command and its arguments. `StdioClientTransport` takes those parameters together with the mapper from `McpJsonDefaults.getMapper()`. `McpClient.sync(...)` builds a synchronous client on that transport, and `initialize()` comes before any listing or calling of tools.

Substitute the absolute path of your own JAR. The weather server uses MCP protocol version 2025-11-25, as supported by the latest stable Java SDK release.